A game developer wants to point Claude at generated files in her `build` folder. Typing `@` and part of a filename in Claude Code finds nothing, because the folder is untracked and listed in `.gitignore`.

The `respectGitignore` setting governs this. It is a Boolean, `true` by default, and allowed in any settings file. While it is `true`, the search in the `@` file picker skips untracked files that match `.gitignore` patterns. Setting it to `false` makes the picker include files that match those patterns:

```json
{
  "respectGitignore": false
}
```

The default isn't an absolute filter. Even with `true`, the picker can still suggest an ignored file, such as when she types a path that starts with `./`. For an occasional lookup she can try that before changing the setting.